Bao, a frontend designer, has joined a group studying an app-building agent. He asks what the starter interface is made with, where the visual guidance lives, and where his colleagues find the cloud setup and everyday commands.

The group is using Anthropic's Long-Horizon Coding Agent Demo, an archived repository built for AWS re:Invent 2025. Two items concern Bao directly. `frontend-scaffold-template/` is a scaffold built on React, Vite and Tailwind, and `prompts/FRONTEND_AESTHETICS_GUIDE.md` contains UI design guidance.

His colleagues care more about the other two. The `infrastructure/` directory holds a CDK stack covering ECR, S3, CloudFront and IAM. The `Makefile` holds all management commands, among them `make deploy-infra` for deploying that infrastructure and `make show-config` for viewing current values.